**Empty `thinking` blocks still go back to Claude Fable 5.2**

A `thinking` block in a Claude Fable 5.2 response can be empty, and the Messages API rule for it is the same as for any other: pass it back unchanged on every turn. Don't edit the blocks or leave out the ones with no text. In a tool-use loop, where the application runs a tool and reports the outcome, the `thinking` blocks travel in the same request as the tool results. Code migrating from Claude Opus 5 should be checked for this.